After every agent turn, Fatima's support-tooling backend makes an extra request to fetch the session, only to log what the turn cost. She would like to drop that call.

The Claude Managed Agents event stream already carries the figure. Each time the session settles into idle, it delivers a `session.usage` snapshot holding the cumulative token counts, the tracked `list_cost` (token cost at public list prices) and the configured budget. No second call to `sessions.retrieve` is needed. In the Python SDK (`anthropic>=0.121.0`), for a `session` created with a budget:

```python
import anthropic

client = anthropic.Anthropic()
BETAS = ["managed-agents-2026-04-01"]

with client.beta.sessions.events.stream(session.id, betas=BETAS) as stream:
    for ev in stream:
        if ev.type == "session.usage":
            print(ev.usage.list_cost.amount, ev.budget.max_list_cost.amount)
        elif ev.type == "session.status_idle":
            break
```

Both amounts are integer strings in minor units, so "12" means twelve cents.